**Should my retry loop handle the thinking block binding 400?**

*Our Claude API wrapper retries failed calls with backoff. One chat keeps returning "The block is bound to a different conversation." We also shipped a patch for the code that rewrote old messages. Will it clear up eventually?*

No, neither step rescues that chat. This 400 `invalid_request_error` repeats whenever you resend the same history, so more attempts change nothing. Your patch doesn't help this conversation either if the earlier edit is still in its history.

The request itself has to change. Either send the `thinking-binding-controls-2026-08-01` beta header with `thinking.block_binding.prefix_mismatch_behavior` set to `"drop_block"`, now and on every later request in that conversation, or strip the named block and all later `thinking` and `redacted_thinking` blocks and keep them out. On Claude Sonnet 5.5 and Claude Haiku 5.5, `block_binding` needs `thinking: {"type": "adaptive"}`.